**`limited` and `unrestricted` side by side**

A Claude Managed Agents session runs in an environment, and the environment's networking mode decides what can be reached from it. In the Python SDK the mode is the `type` inside `networking`:

```python
environment = client.beta.environments.create(
    name="my-dev-env",
    config={
        "type": "cloud",
        "networking": {"type": "limited", "allow_package_managers": True, "allow_mcp_servers": True},
    },
)
```

| Question | `limited` | `unrestricted` |
|---|---|---|
| What do `web_search` and `web_fetch` reach? | Only hosts in `allowed_hosts` | They share the sandbox's full egress |
| What opens to the sandbox? | Each listed host | Everything outbound, not only the web tools |
| When does it fit a web-reading job? | The sites are known beforehand | The sites can't be listed in advance |
| What needs care? | With no hosts listed, the tools return nothing | Keep secrets and sensitive files out |

The environment above lists no hosts. An agent with both web tools enabled would get no page or search result in it, and the remedy is to name the job's sites in `allowed_hosts`. Doing so has a second effect worth knowing: the allowance is not confined to the tools, since every listed host also becomes reachable from the sandbox.

Consider two jobs. One compares prices across three vendors whose sites the user has named; listing those sites under `limited` networking is the approach. The other follows leads to sites nobody can predict, and there `unrestricted` is the remaining option. Whoever configures the job should not select that mode on the user's behalf. Offer it together with the warning that the entire sandbox gains full egress, let the user decide, and if they accept, place no secrets or sensitive files in that sandbox.